Two unrelated-looking jobs broke on the same day at a community radio station. A producer tried to attach the music-library service to a show-planning session already in progress, and the change was refused. A nightly script that checks the stored sign-in for the scheduling service failed too.

Both jobs depend on the MCP connector of Claude Managed Agents (beta), which links agents to Model Context Protocol (MCP) servers for external tools. An organization admin can turn the connector off in the Claude Console. While it is off, updating a session to add an MCP server fails. Validating an MCP OAuth credential in a vault, the registered collection of credentials that sessions reference by ID, fails as well. Before replacing the credential, the station's developer should ask the admin whether the connector is off. The setting is not offered on Amazon Bedrock.